**Giving a TypeScript MCP server a tool**

To expose a tool from an MCP server built on v1 of `@modelcontextprotocol/sdk`, a developer supplies three things: a name, a configuration and an async function that does the work. The configuration carries a display `title`, a `description`, an `inputSchema` and `annotations`. Anthropic's mcp-builder skill, in the anthropics/skills repository, shows these pieces passed together in its Node/TypeScript guide, using the invented tool `example_search_users`. New servers are directed to the v2 guide instead. The method that receives the three parts is `server.registerTool`.

```typescript
server.registerTool(
  "example_search_users",                           // name
  { title, description, inputSchema, annotations }, // config
  async (params: UserSearchInput) => { /* ... */ }  // handler
);
```